One Model Context Protocol (MCP) feature went from introduction to removal in consecutive releases without ever passing through a deprecation period. It arrived in specification revision `2025-03-26` and was gone in revision `2025-06-18`. That feature was JSON-RPC batching, and its ad hoc removal became part of the case for SEP-2596 (created 2026-04-17), which defined a lifecycle with a minimum window between deprecation and removal.